# Pre-deployment checklist for a TypeScript Agent SDK application

Three `query()` defaults are easy to miss on a laptop and can surface after deployment. Each item names the default and the condition that calls for a change.

**Can the SDK find Claude Code?**
The SDK bundles a native Claude Code binary as an optional dependency, and `pathToClaudeCodeExecutable` is resolved from it automatically. If the package manager skips optional dependencies, the SDK throws `Native CLI binary for <platform>-<arch> not found`. In that case, or when the platform isn't in the supported set, point the option at a separately installed `claude` binary. An application compiled with `bun build --compile` hits the same error, and should pass the path that `extractFromBunfs()` returns.

**What happens when an MCP server asks the user something?**
Such a request is called an elicitation. A hook can handle it first. Otherwise it goes to the `onElicitation` callback, which receives an `ElicitationRequest` and an options object holding an `AbortSignal`, and resolves to an `ElicitationResult`. An application that omits the callback has unhandled requests declined automatically.

**How long may external session storage take?**
This matters only when `sessionStore` is set, because `loadTimeoutMs` is ignored otherwise. The option is alpha and defaults to `60000` milliseconds per `sessionStore.load()` or `sessionStore.listSubkeys()` call during resume materialization. A storage adapter that fails to settle in time causes the query to fail instead of hanging.

```typescript
// askUser returns a Promise<ElicitationResult>; store is a SessionStore
const options = {
  pathToClaudeCodeExecutable: "/opt/bin/claude",
  onElicitation: (request, { signal }) => askUser(request, signal),
  sessionStore: store,
  loadTimeoutMs: 30000,
};
```